Developers who build on Amazon Bedrock, Google Cloud, or Microsoft Foundry, and those who call the Claude API directly, all have access to the model that replaced Claude Fable 5. Anthropic named these four platforms when it announced the release in its changelog. The model offered across all of them is Claude Fable 5.1.